Priya, a platform engineer, sends an update that adds four extensions to her company's Claude setup in Slack. The request is refused, and she wants to know which of the four caused it.

In the beta Claude Tag organization API, which manages how Claude takes part in Slack, these extensions are called Plugins. When an update adds a Plugin that is not available to the organization, the API returns HTTP 400 with the error code `plugin_not_available`. The `details` value is a `BetaPluginNotAvailableErrorDetails` object with two fields:

```
error_code: "plugin_not_available"
plugin_ids: array of string
```

`plugin_ids` holds each identifier from the request that names no Plugin available to the organization, in the order sent. Priya reads that array and matches it against her request to see which identifiers were the problem.